# One JWT-SVID from issue to replacement: Idira SWA and the Claude API

Following a single token through its life shows how Idira Secure Workload Access (SWA) connects to the Claude API. SWA is the SPIFFE implementation inside Secrets Manager, a product of Idira (formerly CyberArk).

**Naming.** An SWA trust domain contains node groups, and a node group assigns the workload its SPIFFE ID.

**Issue.** SWA places that ID in a JWT-SVID, short for SPIFFE Verifiable Identity Document. It is a short-lived JSON Web Token. Its lifetime matters to Anthropic, which by default refuses a JWT-SVID that lasts longer than 3600 seconds. The trust domain's `jwt.token_ttl` therefore has to be `3600` or lower before federation is configured.

**Delivery.** In the file-based setup, a tool named spiffe-helper asks the SWA Agent for the JWT-SVID and writes it to a file that the Anthropic SDK reads. While the token sits in that file, any process able to read it can call the Claude API as the workload, so read access belongs to the workload alone.

**Exchange.** The workload trades the JWT-SVID for an Anthropic access token through Workload Identity Federation (WIF).

**Replacement.** Before the token expires, spiffe-helper overwrites it with a fresh one. The SDK rereads the file whenever it needs a new access token.

The delivery stage has an alternative. Application code can fetch the JWT-SVID itself through a token provider, a function passed to the SDK, which keeps the token in memory. That route depends on a third-party SPIFFE library and isn't available in every language.